**Code review: a phase tracker for Managed Agents workflow runs**

This Python handler follows phases in a dynamic workflow run in Claude Managed Agents (beta). A run announces its declared phases in the `phases` list of `workflow_run.created`, each with an `id`, a `name` and a `description`. Events are shown as dicts.

```python
def on_event(event, state):
    if event["type"] == "workflow_run.created":
        state["names"] = [p["name"] for p in event["phases"]]
        state["position"] = 0
    elif event["type"] == "workflow_run.phase_ended":
        state["passed"].add(state["names"][state["position"]])
        state["position"] += 1
    elif event["type"] == "workflow_run.status_ended":
        assert state["position"] == len(state["names"])
```

**Counting by position.** Phases run one at a time today, in list order and at most once each, but the API doesn't promise this. Pair each `workflow_run.phase_ended` with its start through `phase_started_id`, and allow several phases to be open at once. A started phase might also be absent from the list, and the list can be empty.

**Keying by name.** Names aren't guaranteed unique. Use the phase `id`.

**The `passed` set.** Phase events report which phase is open and nothing about whether its work finished. The run's end event says how the run ended.

**The assertion.** Listed phases may never start, even in a run that completes, and no events are sent for them. The actual guarantee is narrower: every phase that starts also ends, and one still open at the run's end gets `workflow_run.phase_ended` before `workflow_run.status_ended`. After the session is archived neither event reaches the stream, so the tracker needs a fallback that lists the session's events.

**The missing branch.** The last case should switch on `result.type`: `completed` (finished, with no verdict on the work), `stopped` (by the agent or by archiving the session, unspecified), `error` (couldn't finish), and a default for unknown values, meaning that the run ended some other way.